Some values that a user or a server supplies to Claude Desktop on 3P can stop taking effect after a proxy is configured through device management. This happens when the MDM profile holds nothing but app-behavior keys: the app then disregards user or server values able to undo the proxy setting. The remedy is to move each such value that the organization uses into MDM. The behavior is tied to the fixed-proxy key `egressProxyUrl` and the proxy auto-config (PAC) key `egressProxyPacUrl`.